When you toggle speed mid-turn in Claude Code, expect the new speed to be in place by the next turn, with the possibility of an earlier change if you are switching fast mode off. A model switch follows its own timing: if enabling fast mode also moves you to another model, the very next request Claude Code makes in the running turn goes to that model. The command behind this is `/fast`, which Claude Code runs as soon as it's sent instead of queueing it.